A self-storage company's unit-rental agent went dark right after its developer added two lines of YAML, and the startup error complains about a key that the server doesn't recognize.

That refusal is how a self-hosted Claude Managed Agents server treats its settings file: a single unknown key prevents startup. The error message says where the offending key is, so the developer goes to that spot first.

From there, the fix depends on the key. A typo or invented name can be compared against `cma-server.example.yaml`, which sits at the top of the release archive and annotates the common keys. It covers the common ones, so a key's absence there doesn't settle the matter. If the rejected setting is one that Anthropic's self-hosted documentation shows, the remedy is to upgrade the server.